**Q: What does `offline_access` actually change in Claude Platform OAuth? I copied it from a colleague's snippet and I'm tempted to delete it.**

Keep it if you want a refresh token. `auth.claude.com` returns an access token for a connection, which is the record (ID starting with `ocon_`) of a link to your app. With `offline_access`, it returns a refresh token for that connection too. The access token and that refresh token together are called the connection's OAuth tokens. Remove `offline_access` and you've removed the thing that gets the refresh token issued, leaving your back end with the access token. Claude Platform OAuth is in beta, and its endpoints, parameters, and behavior can change during that period.